**`inputSchema` to `input_schema`: mapping MCP tools for Claude (TypeScript)**

`inputSchema` is the field in which a Model Context Protocol (MCP) tool describes its input, and Anthropic's Messages API expects the same information under `input_schema`. The TypeScript "Build an MCP client" tutorial (TypeScript MCP SDK 2.0.0 or higher) bridges the two by mapping every tool returned from `listTools()` into an Anthropic tool definition. The `name` and `description` fields are copied unchanged.

```typescript
const toolsResult = await this.mcp.listTools();
this.tools = toolsResult.tools.map((tool) => {
  return {
    name: tool.name,
    description: tool.description,
    input_schema: tool.inputSchema,
  };
});
```